**In what order should my handler inspect a Claude Opus 5.6 response when I use structured outputs and strict tools? Right now I parse first and log the stop reason afterward.**

Reverse that order. The stop reason tells you why the response ended, and with structured outputs or strict tool use on Claude Opus 5.6 it decides what you do with the content:

- **`end_turn`:** This is the only stop reason at which you use a JSON output.
- **`tool_use`:** This is the only stop reason at which you run tool calls.
- **`schema_enforcement_failed`:** The response doesn't match your schema. Discard it and retry, with a limit on the number of attempts.

Amazon Bedrock returns an error instead of the `schema_enforcement_failed` stop reason.